Iterating on an AI agent happens in practice through adding and removing skills, Vercel thinks, even though the system prompt will be dense. Of the four parts Vercel's Andrew Qu says make up an agent (tools, initial system instructions, skills and channels for communicating with it), he judged skills to be probably the one people customize most. Qu offered this view to Anthropic while discussing eve, the framework for building agents that Vercel was releasing.